Swapping a misplaced key out of an MCP tunnel install in Claude Enterprise doesn't disable the key. A setup token or another kind of key that was stored instead of the connect token remains valid afterward, so it needs a separate revocation. Order matters here. Find out what else relies on the key, then revoke it, since revoking cuts those uses off too. This cleanup belongs to the fix for `HTTP 401 Unauthorized` in the tunnel client's log, along with replacing the connect token.